Sensor readings from a beekeeper's hives pile up in a CSV on the server, and the PHP app has been pasting rows into the prompt for an agent to analyse. The developer would prefer to hand over the file itself.

For a Claude Managed Agents session, the PHP SDK uploads the file first. Wrap an open file handle in `Anthropic\Core\FileParam` and pass it to `$client->files->upload`:

```php
use Anthropic\Core\FileParam;

$csvPath = 'data.csv';
$file = $client->files->upload(
    file: FileParam::fromResource(fopen($csvPath, 'r'), contentType: 'text/csv'),
);
echo "File ID: {$file->id}\n";
```

`FileParam::fromResource` takes the resource returned by `fopen` along with a `contentType`, here `text/csv`. Note the path: the upload is on `$client->files`, while session calls are on `$client->beta->sessions`. The returned object's `$file->id` is the file ID, the value to supply when mounting the file in a session.